The clinical-trial-protocol-skill (anthropics/life-sciences) assigns one subskill file, a markdown file of instructions, to each step of its full workflow. The section numbers refer to parts of the protocol being written.

- Step 0: `references/00-initialize-intervention.md`
- Step 1: `references/01-research-protocols.md`
- Step 2: `references/02-protocol-foundation.md` (sections 1-6)
- Step 3: `references/03-protocol-intervention.md` (sections 7-8)
- Step 4: `references/04-protocol-operations.md` (sections 9-12)
- Step 5: `references/05-concatenate-protocol.md` (final concatenation)

Each file is read when its step executes.